Before sending the dashboard link to a colleague, a site director wonders whether the colleague will face a permission prompt or a page that fails to load its numbers. Live dashboards in the Claude for Manufacturing plugin are built as static pages to avoid that.

The skill reads the stored records, computes every figure in code, and bakes the numbers into the HTML it publishes. The page never calls the database when someone opens it. The plugin's rules give three reasons: the page opens with no consent prompt, it works for anyone it is later shared with, and the figures block, which lists the computations behind the page, still covers every number shown. The dashboard stays private until the director shares it himself in claude.ai; no skill shares it.